**When hours cannot be compared with the run standard**

Some operation actuals rows stay `recorded` with a note in `confidence_reason` saying that no check against the routing's run standard was possible. This happens when setup and run hours were booked together as one number, so there is no separate run figure to compare. Operation actuals files may carry hours either split into setup and run or in that single form. The backflush check in Claude for Manufacturing's `data-consolidate` skill calls it a lumped figure, and Claude is told to say plainly that it could not be checked.